Despite its title, the Claude Platform page "Model deprecations" is a reference for the whole lineup: it gives lifecycle status and retirement commitments for every Claude model. Its address is https://platform.claude.com/docs/en/about-claude/model-deprecations. Claude Fable 5.1 (`claude-fable-5-1`) shows what those two terms mean in practice. Its lifecycle status is Active (legacy), so it is still available while Claude Fable 5.2 is the current Fable model, and its retirement commitment is a date not sooner than September 1, 2027.